**Q: We made our Claude API booking agent much terser and each turn is faster. Can I multiply the per-turn saving by the usual number of turns and report that?**

No, because the rest of the conversation may not stay the same. In a multi-turn agent, shorter replies change what the user sees, and that can change what happens next. A customer who no longer sees the cancellation terms in the reply might ask about them, for example, which adds a turn that your arithmetic ignores.

Measure the trimmed output on an eval (a scored set of test tasks) whose user turns respond to the agent's replies. Scripted user messages that stay fixed whatever Claude says can't show this effect.